"Please don't look anything up online" is the line a developer added to the prompt of a trivia-night scoring helper. The helper should mark answers against the host's own key, and she would prefer to remove the web tools from the agent altogether.

Claude Managed Agents lets her turn off single tools while keeping the rest of the agent toolset, the bundle chosen with `OfAgentToolset20260401`. In the Go SDK, where Managed Agents lives under `client.Beta`, the toolset has a `Configs` slice of `anthropic.BetaManagedAgentsAgentToolConfigParamsUnion` values. Each entry configures one tool, and `Enabled: anthropic.Bool(false)` disables it:

```go
Tools: []anthropic.BetaAgentNewParamsToolUnion{{
    OfAgentToolset20260401: &anthropic.BetaManagedAgentsAgentToolset20260401Params{
        Configs: []anthropic.BetaManagedAgentsAgentToolConfigParamsUnion{
            {OfWebFetch: &anthropic.BetaManagedAgentsWebFetchToolConfigParams{Enabled: anthropic.Bool(false)}},
            {OfWebSearch: &anthropic.BetaManagedAgentsWebSearchToolConfigParams{Enabled: anthropic.Bool(false)}},
        },
    },
}},
```

Web fetch and web search are separate tools with separate entries, so her agent definition for `client.Beta.Agents.New` includes both lines.